Four provider types exist for federated actors, one of the identity kinds that usage rows are attributed to in the Claude platform's beta organization Analytics API. AWS has `BetaAnalyticsFederatedActorAWSProvider`, Azure has `BetaAnalyticsFederatedActorAzureProvider`, GCP has `BetaAnalyticsFederatedActorGCPProvider`, and OIDC has `BetaAnalyticsFederatedActorOIDCProvider`. The union that gathers these four alternatives under one name is `BetaAnalyticsFederatedActorProvider`.